**Claude Code showed a hint about a scrolling bug the first time I used the wheel in my JetBrains IDE terminal, version 2025.2. What's going on?**

In version 2025.2, the JetBrains IDE terminal has scroll-wheel bugs that generate stray arrow-key presses and scroll events pointing in the wrong direction. This matters for Claude Code's fullscreen rendering, a research preview that handles scrolling inside the app.

Claude Code spots these bugs while it runs and mitigates them automatically, so you don't have to configure anything. The hint appears on your first scroll when the bug is detected. For the best scrolling, upgrade the IDE to 2025.3 or a later release.